**About 4 minutes to answer a call from Claude's code**

A build that takes 10 minutes outlasts the time that Claude's code allows for a tool result on the Claude Messages API, which is about 4 minutes. The application should answer inside that window with a final `tool_result` explaining that the build is still going. Claude then obtains the output through a later tool call. This limit belongs to programmatic tool calling, where the `caller` field of the `tool_use` block names code execution and the call can't use async tools.